**Settings > Organization has no "Google Cloud project number" row. What did I do wrong?**

Most likely your browser is signed in to a different Anthropic organization. Claude Console links open in whichever organization the browser is currently signed in to.

For Claude Models on Google Cloud (Anthropic managed), enter from Google's side before following any Claude Console link:

1. Visit Claude Platform in the Google Cloud console: console.cloud.google.com/agent-platform/claude-platform.
2. Choose your project.
3. Select **Anthropic managed**, then click **Open Claude Console**.

Return to **Settings** > **Organization** afterward. The **Google Cloud project number** value has to match your project's number, so compare it with the number rather than the project ID.